**Q: Pre-flight checklist, please. About to run a Python job that invites people and edits memberships through the Admin API in a Claude Console org. Which environment variables?**

Two steps come before any Admin API code that invites people or adds, changes, or removes members in a Claude Console organization. Unset `ANTHROPIC_API_KEY`, and put an access token with the `org:admin` scope in `ANTHROPIC_AUTH_TOKEN`:

```bash
unset ANTHROPIC_API_KEY
ant auth login --profile admin --admin
export ANTHROPIC_AUTH_TOKEN=$(ant auth print-credentials \
  --profile admin --access-token)
```

Don't skip the `unset`. With both variables set, the SDK and the `ant` CLI send the API key, and your token goes unused. Obtaining the token takes the admin role. The sign-in also makes `admin` the CLI's active profile for your other shells, so switch back when you finish. Claude Enterprise organizations use the User management samples instead.